A school timetable generator has accumulated model choices over time: `claude-haiku-4-5-20251001` in one job, `claude-opus-4-6` in another, `claude-sonnet-5-6` in the newest. The maintainer wants each job to show a line about Claude's current step and wonders which ones qualify.

All three models support thinking titles, the Messages API beta that streams short status lines while Claude thinks. Titles work on Claude 4 and later models, with adaptive thinking or extended thinking. The adaptive form is `thinking={"type": "adaptive", "display": "titles"}`.

Other supported models include Claude Opus 5.6 (`claude-opus-5-6`), Haiku 5.5 (`claude-haiku-5-5`), Fable 5.2 (`claude-fable-5-2`), Mythos 5.2 (`claude-mythos-5-2`), `claude-mythos-preview`, `claude-sonnet-4-6` and `claude-opus-4-5-20251101`. Each request must stream and send the `thinking-display-titles-2026-12-01` beta. On Amazon Bedrock's `bedrock-runtime` endpoint, Claude 4.6 and earlier models might reject that header with a 400 error.